**I host an MCP server at `192.168.1.50` over plain HTTP, and Claude Code says "Refusing to send credentials to non-https token endpoint". What's the proper way to fix it?**

Serve the OAuth token endpoint over HTTPS. One way is to place the MCP server behind a reverse proxy or a tunnel that terminates TLS, and to configure the server so that it advertises the `https://` address.

The error arises because Claude Code's v2 MCP runtime by default sends token requests only to HTTPS endpoints or to `localhost`, `*.localhost`, `127.0.0.1`, or `::1`. HTTPS is the preferred fix over starting Claude Code with `MCP_SDK_GENERATION=v1`, which can leave credentials unencrypted on the network.